A video-captioning startup copies its agent handler onto a newly provisioned machine, where it will run under its own service account. The code points at a folder called `/workspace`, which the new machine does not have.

In Claude Managed Agents (beta), a webhook-triggered self-hosted worker runs tool calls in a working directory on the handler host. Anthropic's sample handlers use `/workspace`, which the Python SDK receives through the `workdir` argument:

```python
client.beta.environments.work.worker(workdir="/workspace")
```

Two things have to be true before the handler starts: the directory exists on that host, and the user running the handler can write to it. The startup therefore creates `/workspace` and grants the service account write access during setup. On macOS the root volume is read-only, so a developer creates `~/workspace` and passes its full path, because the SDK doesn't expand `~`.